Asking "who would buy this" about a company is one way to set off a skill for finding acquirers in Anthropic's anthropics/financial-services repository. Five other phrases do the same: "potential acquirers", "strategic buyers", "financial sponsors", "buyer universe" and "buyer list". A user who prefers an explicit command for a strategic and financial buyer universe can type the one below, with the company in place of the bracketed argument. Both the phrases and the command come from the Investment Banking plugin, where the skill is named buyer-list.

```
/buyer-list [company]
```